**Exercise: finish a streaming method for `claude-opus-5-6` in Java**

A colleague left this Anthropic Java SDK fragment unfinished. `client` is an existing SDK client. Fill the three gaps, then answer the two follow-up questions.

```java
MessageCreateParams params = /* gap 1 */;

MessageAccumulator accumulator = MessageAccumulator.create();
try (StreamResponse<RawMessageStreamEvent> streamResponse = client.messages().createStreaming(params)) {
    streamResponse.stream()
        /* gap 2: give every event to the accumulator */
        /* gap 3: print text as it arrives */;
}
Message message = accumulator.message();
```

**Gap 1.** The request needs a model, a token limit written as a `long`, and a user message:

```java
MessageCreateParams.builder()
    .model("claude-opus-5-6")
    .maxTokens(64000L)
    .addUserMessage("Write a haiku")
    .build()
```

**Gap 2.** The answer is `.peek(accumulator::accumulate)`. It sits first in the chain so that the accumulator, the helper that assembles the complete `Message`, receives all events before the later steps narrow them to text.

**Gap 3.** Two `flatMap` steps select content block deltas and then the text inside them, and `forEach` writes it out:

```java
.flatMap(event -> event.contentBlockDelta().stream())
.flatMap(deltaEvent -> deltaEvent.delta().text().stream())
.forEach(textDelta -> System.out.print(textDelta.text()))
```

**Follow-up A.** Suppose the colleague stops reading partway through because enough text has been shown. What does the last line do? It throws, since `accumulator.message()` requires that the stream was read to its end.

**Follow-up B.** Suppose the call moves from `client.messages()` to `client.beta().messages()`. Which helper is affected? The accumulator: a stream from the beta client uses `BetaMessageAccumulator` in place of `MessageAccumulator`.